Prompt cache duration on the Claude API comes in 5-minute and 1-hour settings, and in Anthropic's 20-issue triage job the two cost the same at a small share of paused turns. The median break-even share was about 3.3% on Claude Sonnet 5 (45 sessions), 3.1% to 3.2% on Claude Opus 5.5 (36 sessions at each of `medium` and `high` effort), and about 3.1% on Claude Sonnet 5.5 (45 sessions). A cost model derived each session's share from the context size at each of its turns.